**Q: Can Claude help me study inside Claude Academy, like draw out a confusing paragraph or test whether I understood it?**

Yes, three Claude Academy features cover that. Visualize takes a passage from a lesson and turns it into a diagram. Quiz me tests you on a passage from a lesson. Knowledge checks let you chat with Claude and receive feedback on how well you understand the material.

For your confusing paragraph, Visualize handles the drawing and Quiz me handles the testing. If you sign in with a Team or Enterprise account, these features work only when your organization's Claude in Academy setting is on and you hold an eligible seat. With a Free, Pro, or Max account, you can use Claude there without an admin enabling anything.